**Rules for `gateway_auth_source=entra`**

In the Claude Office add-in manifest, `gateway_auth_source=entra` makes the user's Microsoft Entra access token the gateway credential, and it depends on other keys. It requires `entra_scope`, and therefore also `graph_client_id` and `entra_sso=1`; the `build-manifest.mjs` script from the `claude-for-msft-365-install` plugin enforces this. The setting implies `gateway_auth_header=authorization`, so that key can be left out. A `gateway_token` should not be set alongside it, because the token is ignored and the script prints a warning.